# Walkthrough: A Personal Injury Case Inside Eve Legal

This walkthrough follows a case through Eve Legal's platform for plaintiff law firms, using the workflow described in Anthropic's customer case study.

1. **A prospective client calls.** Eve transcribes calls to the firm's call center and scores each one, so the intake team knows immediately which cases it can help with. Voice agents also answer, prioritize, and sign potential clients automatically.
2. **Records arrive.** A personal injury file runs from 2,000 to 100,000 pages of unstructured records. Previously a paralegal read it line by line to build the medical chronology, which records the injuries, the treatment timeline, the cost, and what came after.
3. **Each document is processed.** Claude classifies the new document, triggers the right workflow, extracts the contents, and builds them into the chronology and downstream drafts. The system doing this is agentic; Eve moved it off a retrieval-augmented generation (RAG) architecture about a year before the case study.
4. **Treatments are put in order.** Injury cases turn on when treatments happened and in what sequence. Chief Product Officer Matt Noe, speaking while Claude Opus 4.8 was the default for Eve's most complex work, called Claude's temporal reasoning the standout. He also said Claude "always stands at the top" on faithfulness and grounding on long documents.
5. **The lawyer works with the results.** Lawyers chat with their cases directly inside Eve, and Claude drafts demand letters in the firm's house style.
6. **Monitoring continues at night.** Claude watches thousands of cases across the firm each night and deploys agents based on the findings.

The case study lists house-style drafting among the platform's heaviest Claude workflows, alongside dissecting case files that stretch to 70,000 pages and analyzing a firm's operations and lawyer performance.